A 401 response or a signature error in a Zoom Meeting SDK Electron app directs attention to the backend and the credentials. The places to look are the claims placed in the backend-generated signature, time skew, and whether the Meeting SDK app credentials match. This mapping is one branch of the fast decision tree in the Meeting SDK Electron 5-Minute Preflight Runbook, which belongs to the partner-built Zoom plugin for Claude.